A `null` in the `workspace_id` field of a row from Claude Platform's beta Usage and Cost Analytics API is expected when the query didn't group by workspace. Dimensions are chosen with `group_by[]`, which takes five at most. Anyone migrating from the legacy cost report will find its `description` grouping gone; `/v1/organizations/analytics/cost` does offer `cost_type` and `token_type` splits, outside the five-dimension cap. Whichever filter you use on the cost endpoint is also accepted on `/v1/organizations/analytics/usage`, and vice versa.